**`*Delete` and `*Archive` mutations in Linear**

Linear's `*Delete` mutations are soft deletes: they move a record to the trash, where it can be recovered for 30 days. Its `*Archive` mutations archive a record instead, and an archived record stays recoverable indefinitely. To see archived records in a connection, which is a paginated list field such as `issues`, a caller sets the argument below. The `linear-api` skill in Anthropic's claude-tag-plugins repository documents this behavior of the Linear GraphQL API.

```graphql
includeArchived: true
```